A veterinary clinic's scheduling agent on the Claude API reads pet owners' emails through a tool that returns the raw message body. An owner could write something that looks like markup or like another tool's answer.

Two steps in the clinic's code lower that risk before the text goes into a tool result. The code says where the text came from, and it escapes angle brackets, replacing `<` with `&lt;` and `>` with `&gt;`. In Python:

```python
def prepare_email(body: str) -> str:
    escaped = body.replace("<", "&lt;").replace(">", "&gt;")
    return f"Body of an email from an outside sender:\n{escaped}"
```

The returned text goes in the call's `tool_result` block. Escaping is skipped for text that Claude must see exactly, such as source code that it edits. Neither step removes the risk of prompt injection, so risky actions stay guarded by checks in the application's code.